**Expected a cost code, received an empty object**

*My cost report reads `tags` from Compliance API remote sessions and some come back `{}`. Can I conclude nobody labeled them?*

Not from that alone. Untagged sessions return `{}`, but so can others, for example when the session is in a project, when it's stored under a customer-managed encryption key, or when its Claude Enterprise organization isn't eligible for tags.

To check the project case, don't rely on `GET /v1/compliance/apps/sessions/remote/{session_id}/messages`: `claude_project_id` is always `null` in that transcript response. Find the session through the list endpoint, `GET /v1/compliance/apps/sessions/remote`, and see there whether it belongs to a project.